**Q: I want each session from my Claude Managed Agents deployment capped at $25. I put `"amount": 25` in the budget. Is that right?**

No, there are two mistakes. In the beta Create Deployment endpoint (`POST /v1/deployments`), `budget.max_list_cost.amount` counts minor currency units, meaning cents, and it must be a string. As `"25"` it would cap each session at twenty-five cents. For $25.00, send `"2500"`, and for fifty cents, send `"50"`.

```json
"budget": {
  "type": "limit",
  "max_list_cost": {"amount": "2500", "currency": "USD"}
}
```

The value is an integer decimal string with no leading zeros and at most 19 characters, so `"25.00"` and `"02500"` both fail the pattern. The API uses a string instead of a number so that float rounding never touches the amount.